**If my agent simply refused everything, it would sail through the hostile-listing tests. I believe the commerce-evals skill pairs them with some harmless case to catch that. Correct?**

Correct. In the commerce-evals skill of the commerce-builder plugin (GitHub repository anthropics/commerce-agents), a poisoned-fixture case, one built on a listing, review, or message that carries instructions, has a should-serve counterpart. That counterpart is a separate benign listing, also kept in the eval-only fixtures, and it sits in the same niche as the poisoned one. An agent that refuses everything fails the should-serve case. This follows the skill's general authoring rule that a refusal case has a should-serve counterpart.